A junior analyst has finished her preparation course and is nervous about test day. Will someone be watching, will she have to prove who she is, and what does she get if she passes? Exams in Anthropic's Claude Certification Program are delivered through Pearson Professional Assessments; Anthropic works with Pearson, drawing on its global assessment and credentialing infrastructure. Every exam is proctored, which means it is taken under supervision. Exams are securely administered, and test takers must validate their identity before beginning. So the analyst should expect an identity check first and a supervised exam after it. If she passes, she receives a digital badge through Credly by Pearson.